`new Promise()` wrapped around a Claude stream's `.on()` events is an anti-pattern in the Anthropic TypeScript SDK. The wrapper is meant to let code wait for the stream to end, but `finalMessage()` does that job already and handles all completion, error and abort states internally. Drop the wrapper and await the method on the stream that `client.messages.stream()` returns:

```typescript
const stream = client.messages.stream({
  model: "claude-opus-5-6",
  max_tokens: 64000,
  messages: [{ role: "user", content: "Draft a release checklist" }],
});

const message = await stream.finalMessage();
```